Annotating the response of an MCP tool is an idea whose place in the Model Context Protocol has not been decided in the charter that raises it. The term for it is tool response annotations. The MCP Tool Annotations Interest Group names it among its open questions and considers it, alongside runtime annotations and other extensions, when thinking about the long-term future of the annotation model. The group can recommend but cannot change the specification.